Search results and previously fetched content can both supply further URLs for the `web_fetch` tool of a Managed Agents agent on Amazon Bedrock. With the Anthropic Terraform provider, both count unless the configuration changes the default of "all". The alternatives are "none", an `only` list or an `except` list, where the two valid names are "web_search" and "web_fetch". The `anthropic_beta_bedrock_agent` resource exposes this as `web_fetch.url_sources.server_tool_results`. The example leaves out URLs found in `web_fetch` results.

```terraform
url_sources = {
  server_tool_results = {
    except = { tools = [{ name = "web_fetch" }] }
  }
}
```